Thirty engineers at a mapping company are moving to Claude Code, and the platform administrator, Renee, does not want each of them hand-editing configuration.

The company uses Claude Models on Google Cloud (Anthropic managed), the Anthropic-run Claude API reached via its Google Cloud project, with Claude Code v2.1.307 or later. The team rollout has three parts. Renee places this `env` block, with the company's own IDs, in a managed settings file on every developer's machine:

```json
{
  "env": {
    "CLAUDE_CODE_USE_ANTHROPIC_GOOGLE_CLOUD": "1",
    "ANTHROPIC_GOOGLE_CLOUD_PROJECT": "my-project-id",
    "ANTHROPIC_GOOGLE_CLOUD_WORKSPACE_ID": "wrkspc_01ABCDEFGHIJKLMN"
  }
}
```

She then grants each developer the `roles/claude.user` IAM role on the project. Finally, each person runs `gcloud auth application-default login` on their own computer. Server-managed settings are unavailable with this provider, so enforcement uses managed settings per machine.